Storing a credential for Claude Managed Agents, rotating it later, and handling OAuth refresh all point to one feature: the vault. A developer creates the vault and adds credentials to it, and archive is available for the vault as well. One place where this is used is the MCP connector, which takes credentials from a vault and injects them at the session.